**Instrumented apps no longer use the CLI's OTLP endpoint**

An app instrumented with OpenTelemetry and launched through Claude Code's Bash tool used to pick up the CLI's own OTLP endpoint from its environment. Claude Code 2.1.128, released May 4, 2026, ended that for four kinds of subprocess: Bash, hooks, MCP and LSP. What they ceased to inherit was the family of environment variables matching `OTEL_*`.